When an RBAC Group has more members than fit in one response, the Claude API's beta List RBAC Group Members endpoint delivers them in pages. To move on, the caller copies the `next_page` token out of the response just received and sends it with the following request. The query parameter that carries this token is `page`, an optional string. Access to the RBAC Groups API is limited to Claude Enterprise organizations.